# Recipe: a code reviewer without web tools

**Goal:** declare a Claude API review agent with its web tools disabled, a skill, a limited-network environment and a memory store.

**You need:** the `ant` CLI at version 1.30.0 or later, for the `ant apply` command that creates resources from files.

**1. Make the directories.** Each kind of resource has its own. This recipe uses `agents/`, `environments/`, `memory_stores/` and, by convention, `skills/`. A fuller project may add `deployments/` and `vaults/` (vault files require CLI 1.34.0 or later).

**2. Write the skill.** Unlike other kinds, a skill is a directory, uploaded as a single bundle. Create `skills/pr-summary/SKILL.md` with `name` and `description` in the frontmatter.

**3. Write `agents/reviewer.md`.** The `configs` list disables individual tools in the toolset, and the relative path attaches the skill.

```markdown
---
name: Code reviewer
model: claude-opus-5-6
tools:
  - type: agent_toolset_20260401
    configs:
      - name: web_search
        enabled: false
      - name: web_fetch
        enabled: false
skills:
  - ../skills/pr-summary
---

You review pull requests for correctness, security, and readability.
```

**4. Write `environments/cloud.yaml`.**

```yaml
name: review-env
description: Cloud container with limited networking for review sessions.
config:
  type: cloud
  networking:
    type: limited
    allow_package_managers: true
```

**5. Write `memory_stores/review-notes.yaml`.** Two keys, `name` and `description`, are enough.

**6. Apply.** Running `ant apply .` handles the whole directory, and afterward `claude-lock.json`, the lockfile, has an entry for each file in the project. To apply a single file, name it, as in `ant apply agents/reviewer.md`.

**Variation:** the agent, environment and memory store files each hold their kind's create request body, so any of them could be YAML, JSON or Markdown.